The "Create a Zoom Doc" example in the partner-built Zoom plugin's zoom-mcp skill closes with three sample prompts. The first is "Create a Zoom Doc with the action items from today's planning meeting." The second reads "Search for the product review and publish the recap as a Zoom Doc." The third, "Turn these Markdown notes into a Zoom Doc.", starts from notes instead of a meeting. The plugin is part of Anthropic's knowledge-work-plugins GitHub repository.